Trust and sensitivity annotations, the subject of the Model Context Protocol (MCP) specification proposal SEP-1913, matter both to people working on security and to people working on tool annotations. Separately, metadata at the skill level may interact with tool annotations when it comes to discovery and filtering. Those two overlaps explain why the Security Interest Group and the Skills Over MCP Working Group are listed as related groups of the MCP Tool Annotations Interest Group.